**Beginner question: what are all these fields starting with `Of` in `anthropic.ToolUnionParam`, and can I fill in several at once?**

Each one is a variant of a union, a value that can take one of several shapes. The Anthropic Go SDK models a request union as a struct with an `Of`-prefixed field per variant. Only one of those fields can be non-zero, and that field is what gets serialized. To send two tools, build two union values:

```go
tools := []anthropic.ToolUnionParam{
	{OfTool: &toolParam},
	{OfBashTool20250124: &anthropic.ToolBash20250124Param{
		Type: "bash_20250124",
		Name: "bash",
	}},
}
```

In this snippet, `toolParam` is an `anthropic.ToolParam` that you defined earlier. `param.IsOmitted()` checks whether a given variant is set.